**Q: Output styles in the Claude Desktop Code tab: supported? How do I switch or make one?**

They are supported. Claude Desktop v1.44121.1, released on 2026-09-02, added Claude Code output styles to Code, with these controls:

- To view and switch styles, use the "Output style" submenu in the session menu, or type the command below.
- To create your own, choose "New style…", which drafts a custom style from a plain-language description that you write.
- To pick a default style, use the setting in Settings › Claude Code.

```
/output-style
```

The submenu and the `/output-style` command both serve for viewing and switching styles, so use whichever is closer to hand.